**Q: I've done the Claude organization data export before. Is that also how I export audit logs?**

Audit logs have their own process. An Enterprise Primary Owner who wants to export them should follow the Help Center article "How to access audit logs," at https://support.claude.com/en/articles/9970975-how-to-access-audit-logs.

The organization data export you've used, the "Export Data" button under Organization settings > Data and privacy, provides your organization's conversation data and user data, and it is open to Primary Owners on both Team and Enterprise plans. For audit logs on a Claude Enterprise plan, use the steps in the audit log article instead.